A weather-dashboard developer needs an agent that installs a few Python libraries and pulls data from one API. Opening the whole internet seemed the quickest way to make both work.

In Claude Managed Agents (beta), `limited` networking with an explicit host list covers this need with less risk than `unrestricted` mode. The setting belongs to the environment, the sandbox configuration that sessions reference. With the Python SDK:

```python
environment = client.beta.environments.create(
    name="weather-dashboard",
    config={
        "type": "cloud",
        "networking": {
            "type": "limited",
            "allowed_hosts": ["api.example.com"],
            "allow_package_managers": True,
        },
    },
)
```

`allowed_hosts` opens `api.example.com`, written as a bare hostname with no scheme, port or path. `allow_package_managers`, which defaults to `false`, adds a set of public package registries and code hosts that Anthropic maintains, including `pypi.org` and `github.com`. The agent can then install its libraries and reach its one data API.